**Q: I've always assumed the Compliance API only logs changes. So if someone just looks at our member list or downloads it, there's no record, right?**

There is a record. The Compliance API's activity feed (`GET /v1/compliance/activities`) has types for reading and exporting membership data as well. `org_user_viewed` means an organization user was viewed, and `org_users_listed` means the users were listed. For invites, the equivalents are `org_invite_viewed` and `org_invites_listed`. When the members list is exported as CSV, the feed logs `org_members_exported`.

To retrieve only the exports:

```http
GET /v1/compliance/activities?activity_types[]=org_members_exported
```